A team that wants Claude replies without up-front reasoning on AWS should confirm which platform it uses, because the model lists differ. One list runs Claude Haiku 4.5, Sonnet 5, Opus 4.7 and Opus 4.8, then adds Claude Sonnet 5.5 with `between_tools` and Claude Haiku 5.5 and Claude Opus 5 with `disabled`, those last three capped at `high` effort. That is the Messages API's support for turning off thinking on Amazon Bedrock. The bedrock-runtime listing is longer, adding Claude Opus 4.6, Opus 4.5 and Sonnet 4.6.